**Q: Am I right that in Claude for Manufacturing a hand-authored record still carries a `cad_backend` field, even though Fusion is the only CAD backend?**

You are right. The `cad_backend` field travels with every output that came from CAD, on the variant manifest and on the geometry estimate alike. Its value is `fusion`, or `none` for anything hand-authored. The plugin's CAD adapter reference gives two reasons. A record with no backend cannot be told apart from one that nobody thought to check. And on the day a second CAD connector appears, every existing record needs to already carry the field it will be filtered on.